**Why a package installed mid-session is missing from another Claude Code cloud session**

Suppose you ask Claude to install a missing tool during one Claude Code cloud session and then open a different session. The tool won't be there, because mid-session installs stay with the session in which they were made. For a package that isn't pre-installed and that your sessions keep needing, put the install command in the cloud environment's setup script, the Bash script that prepares a new session.